SEP-2260, a Model Context Protocol (MCP) proposal created 2026-02-16, requires server-to-client requests such as `roots/list`, `sampling/createMessage` and `elicitation/create` to be associated with an originating client request. It listed three cases in which a server implementer has nothing to change: the server uses these requests only within tool handlers, it uses them only within resource or prompt handlers, or it sends them synchronously as part of processing a client request.